In many investigations the hard part is not locating information but knowing what to look for next, given what was just discovered. Automations with fixed steps cannot make that call, because their sequence is set before the work starts. An agent that follows leads, reconciles conflicting sources and stops once it has enough to answer can make it. Developers build agents of this kind, which explore external systems on their own and need no predefined workflow, with the Claude Agent SDK.